**Making the Choose workspace button appear**

The **Choose workspace** button of a Linked billing app (beta) stays out of sight until the app has a saved operator. In the Claude Console, go to the app's **Client authentication** tab, pick an account under **Operator service account**, and click **Save**. After that, the button shows up as part of **Default workspace for platform auth mode OAuth tokens**, the setting known as `connection_token_workspace_id`.